Two rounds of a pub-quiz host app should survive each summary intact, yet only one does. The developer held back `history[-2:]`, counting list entries as though each were a full round.

Anthropic's Python example program for keep-tail compaction, the beta Claude API technique (header `compact-2026-09-04`, shown on `claude-opus-5-6`) that summarizes older turns and keeps recent ones word for word, counts differently. A turn there is one `user` message together with the assistant's reply, which makes two messages. Keeping the last two turns means cutting four messages from the end:

```python
KEEP_TURNS = 2
split = -2 * KEEP_TURNS
older, recent = history[:split], history[split:]
```

The split runs after a reply has been appended, so `recent` begins with a `user` message. If the quiz app adds tools, the cut must also keep every tool call on the same side as its result.